The Bash sandbox in Claude Code 2.1.323 ignores one kind of write grant on macOS, Linux and WSL: access granted through a symlink that sits in a writable folder and leads elsewhere or to a missing path. A grant made that way no longer gives write access. The changelog's instruction is to grant the real path instead.